**Is `eager_input_streaming` a request option?**

*A colleague told me to enable eager input streaming, so I was about to put it beside `stream: true` in my tool runner call. Right spot? And what does it change?*

It goes on the tool definition, not on the request. In the Claude API TypeScript SDK (`@anthropic-ai/sdk` 0.136.0 or later) with the beta Zod helper:

```typescript
const searchNotes = betaZodTool({
  name: "search_notes",
  description: "Search saved notes",
  inputSchema: z.object({ query: z.string() }),
  run: async ({ query }) => `No notes match ${query}`,
  eager_input_streaming: true,
});
```

The flag affects `input_json_delta`, the delta that carries a tool call's input. Without it, the API buffers each tool-input parameter and `input_json_delta` lands in one burst at the end, even on a streaming request. With it, the input streams as it is generated. On SDK releases before 0.136.0, write `{ ...betaZodTool({...}), eager_input_streaming: true }` instead.